A spreadsheet tracks which agents and environments belong to a legal-research startup's case summarizer, and it is usually out of date. The team wants those definitions reviewed and committed like the rest of its code, with the IDs recorded somewhere trustworthy.

`ant apply`, part of the `ant` CLI, lets the team keep agents, environments and other Claude Managed Agents resources as version-controlled files in the repository. After it runs, the IDs can be read from `claude-lock.json`. Every entry under `resources` is named after its file, so the agent defined in `./agents/summarizer.md` appears under that name, with an `id`.

The `id` values of the agent and the environment are what start a session:

```bash
ant beta:sessions create \
  --agent agent_011CYm1BLqPXpQRk5khsSXrs \
  --environment-id env_01595EKxaaTTGwwY3kyXdtbs \
  --title "Case summary"
```